Canva is a design and collaboration platform with over 5,000 employees. Anthropic's customer story about the company lists it as a software business in the Asia Pacific region using the Enterprise plan. According to that story, Canva gave its teams Claude for Work, and the result was rapid demand and widespread adoption across the organization. The employees using Claude range from engineers to product managers.